A hobbyist named Tomás is writing his first Model Context Protocol (MCP) server, following an older tutorial. The tutorial has the server learn which folders it should work in, request model completions through the client, and send log messages over the protocol. He wonders whether all three steps are still worth copying.

Those steps correspond to the MCP features Roots, Sampling, and Logging. MCP specification revision 2026-07-28 deprecated all three under SEP-2577. Since Tomás's server is a new implementation, he should not add support for any of them.

His friend Lena, who maintains an existing server that already uses them, is in a different position. The three features remain fully functional during the deprecation window, so her server keeps working while she plans a migration. They are still scheduled for removal under MCP's feature lifecycle and deprecation policy.